Search queries pile up by the million on a hardware retailer's site, and a developer wants each one tagged with a department as cheaply as possible, whenever the job finishes. The lowest rate in the Message Batches API price table belongs to Claude Haiku 5.5: $0.05 / MTok input and $0.25 / MTok output, with MTok meaning one million tokens. That rate applies only to prompts up to 100,000 tokens, which short queries easily satisfy. Tagging 20 million input tokens into 2 million output tokens comes to $1.50.

If the developer later pastes a huge catalog into each prompt and passes 100,000 tokens, Claude Haiku 5.5 costs $0.25 / MTok input and $1.25 / MTok output. Even that higher tier is half of the Claude Haiku 4.5 batch rate, $0.50 / MTok input and $2.50 / MTok output.